**The Recently blocked tab in `/permissions`**

The **Recently blocked** tab, found by opening `/permissions` in the Claude Code terminal, lets you approve a WebFetch call that the auto mode classifier blocked, so Claude can retry it. The classifier reviews fetches in auto mode in place of a prompt, which is why a block can happen without you being asked. Adding an allow rule for the domain, such as `WebFetch(domain:example.com)`, is the other fix for a fetch blocked this way.